A startup founder plans to copy a demo agent's configuration straight into his own project to save time, assuming it models every safeguard. For the openshell-policy demo in anthropics/claude-quickstarts, that assumption is wrong. The one control this demo shows is the sandbox: an NVIDIA OpenShell sandbox whose network policy is proved to stay inside a signed ceiling on access.

Two other settings are left loose. The demo agent keeps `bash` on the toolset's default, `always_allow`, and its Claude Managed Agents sessions have no budget. The quickstart's README advises setting both, as the security guide describes, for agents of your own. So when the founder builds his agent, he sets the `bash` permission and gives his sessions a budget, in addition to the sandbox policy.